The customer-escalation skill in Anthropic's customer-support plugin directs Claude to pull context from several tools. The support platform supplies related tickets, the timeline of communications and previous troubleshooting. Chat supplies internal discussions and similar reports from other customers. The knowledge base supplies known issues, workarounds and documentation. Two more tools are used only if connected: the CRM (customer relationship management system) for account details, key contacts and previous escalations, and the project tracker for related bug reports or feature requests and engineering status.